A data science student named Wei pays for Claude Pro, but when Claude Code asks her to sign in, the account she wants isn't offered as a choice. She has closed and reopened the login prompt several times with no change.

When Claude Code doesn't show the option to authenticate with a preferred Pro, Max, or Ultra account, the remedy is to update Claude Code in four steps:

1. Inside Claude Code, end the active session completely with `/logout`.
2. Update the tool by running `claude update`.
3. Quit and restart the terminal entirely so the change takes effect.
4. Start Claude Code again with `claude` and pick the correct account.

In order, the commands look like this:

```
/logout
claude update
# restart the terminal completely
claude
```

At the final step, Wei chooses her Pro account.